A bare report that workspace settings failed to update, or a message that Anthropic can't check the bucket's setup, warrants another save before you involve your Anthropic account team, who handle a repeat of the error. For customer-owned Amazon S3 storage in Enterprise Frontier Safeguards (in beta), first confirm in the Claude Console that the bucket remains chosen under both **Safety Case and Transcript storage** and **Sealed Safety Data storage**.